The developer of a spreadsheet-cleanup product has already plotted score against spend for several Claude models at each effort level. He is tempted to add a second model and ship it on Friday.

A second model belongs in the design only if the curve shows a gap that effort can't close. In that case he adds the multimodel strategy that fits. An advisor setup, where a smaller model runs the loop and escalates on demand, suits serial work that is hard in spots; the Claude API's advisor tool is a beta feature. An orchestrator, where a frontier model delegates bulk work, suits work that fans out across independent files. He then re-runs the same test suite.

The winning configuration runs in shadow on a slice of traffic before cutover. After the switch, the suite keeps running, since results drift as models and prices change.